**The right point buried among unverified claims**

A technical writer notices that her documentation assistant usually includes the correct instruction and then pads it with plausible statements that she cannot confirm. She wonders whether such replies should pass her tests.

A matching case appears in the recorded end-to-end evaluation of the Claude Cookbook's Retrieval Augmented Generation (RAG) guide (July 2, 2024), where Claude 3.5 Sonnet judged answers generated by Claude 3 Haiku against reference answers. One answer correctly said that Claude's response could be pre-filled using the assistant role. It also added claims about system prompts, simulating conversations and `max_tokens` that were absent from the reference and might not have been accurate.

The judge set `is_correct` to false, explaining that it wanted to be strict about accuracy with documentation and that potential misinformation sat beside the correct point. Elsewhere in the same run, extra detail that did not contradict the reference was accepted.